A real estate brokerage's admin tool flags connectors that look unused, based on user counts from the Claude Enterprise Analytics API. It flagged a connector showing `null` in late November 2026, yet agents said they relied on it daily.

The Get Connector Usage endpoint had an undercount. In chats reached by the session counting change (a new rule for when a chat in Chat and Cowork unified counts as a session), `individual_auth_distinct_user_count` and `managed_auth_distinct_user_count` left out users who used a connector. A fix went live on November 23, 2026. For most organizations, the two counts now include most of those users. They can be higher, and can show a number where they used to be `null`.

The fix applied to data for November 19, 2026 (UTC) and later, so the brokerage should pull those days again, since stored counts can change. Earlier days were not recounted.